**Federation issuers in the Claude API, and how they are retired**

Workload identity federation (WIF) on Claude Platform involves external identity providers (IdPs) that an organization has chosen to trust. The Claude API records each such provider as a federation issuer, represented by the `FederationIssuer` object. A federation issuer is a registered external OpenID Connect (OIDC) identity provider that the organization trusts for the jwt-bearer grant defined in RFC 7523.

The `issuer_url` field ties the record to the tokens. A JSON Web Token (JWT) names the party that issued it in its `iss` claim, and the `issuer_url` of the federation issuer must match that claim exactly. An issuer named `github-actions`, for example, can have the `issuer_url` `https://token.actions.githubusercontent.com`, and the `iss` claim must then be that same string.

An organization that is finished with a provider archives its issuer through the Archive Federation Issuer endpoint:

```
POST /v1/organizations/federation_issuers/{federation_issuer_id}/archive
```

The operation is idempotent. Sending the call a second time for an issuer that is already archived returns the issuer with its original `archived_at` value, so the timestamp keeps recording the first archival and is not overwritten by the repeat.

One precondition applies. Federation rules reference issuers, and the endpoint answers with HTTP 400 while any live rule, meaning one that has not been archived, still references the issuer. The caller also needs an OAuth access token with the `org:admin` scope, since Admin API keys are not accepted here.